**`<parameter> is not available to a tenant's key` (400)**

The message `<parameter> is not available to a tenant's key` accompanies a 400 error on an Analytics API request sent with a Claude for Government tenant usage key (beta), a key that reads usage and estimated cost across a tenant's organizations. The placeholder stands for the parameter that was refused. Either leave that parameter out of the request, or send the request with an organization's key.